A travel agent's developer notices that her Ruby assistant handles one lookup and then quits, even when a question needs a forecast first and an alert check afterwards. Her code calls Claude, runs a tool, calls Claude once more and prints.

She needs the tool loop from `process_query` in the Ruby Model Context Protocol (MCP) client tutorial. Each turn of the loop does three things:

1. It runs every tool that Claude asked for in the response.
2. It sends all of the results back in one message.
3. It calls Claude again with the tools attached.

The loop repeats until Claude answers without a tool call or until `MAX_TOOL_TURNS` is reached. That constant is 10, and the loop is written as `MAX_TOOL_TURNS.times do`. Attaching the tools on every call lets Claude keep calling them across turns, while the cap bounds how long one query continues.